**SSH connections that time out during sign-in in Claude Desktop**

Thirty seconds is the default time that Claude Desktop allows an SSH connection before it times out. Routes that pass through a jump host or a `ProxyCommand` can get longer when the OpenSSH client connects. That may still fall short on a consistently slow route, or while a user is typing or approving a sign-in. The remedy in those cases is a sufficiently long `ConnectTimeout` in the host's entry.